Before every commit, the developer of a home-brew coffee journal blanks out a secret string in a PHP file, and pastes it back afterwards to keep testing Claude locally.

The Anthropic PHP SDK makes that ritual unnecessary, because its client needs no key in code:

```php
use Anthropic\Client;

$client = new Client();
```

Constructed with no arguments, the client resolves credentials from the environment: `ANTHROPIC_API_KEY`, `ANTHROPIC_AUTH_TOKEN`, or a profile from `ant auth login`. This default is the preferred form for local development, and keys should not be hardcoded. The developer sets up one of those three on the laptop, deletes the string from the file, and uses the same `$client` for Claude Managed Agents calls such as `$client->beta->sessions->create`. Passing `apiKey:` to the constructor is reserved for cases where a specific key must be injected.